**Blocking `.env` reads in every permission mode**

A "never read `.env`" rule has to survive whichever permission mode a Claude Code session is using, even auto mode or `bypassPermissions`. Only a rule that holds across all modes fits, and `deny` permission rules do. They sit beside `allow` and `ask` entries in `.claude/settings.json`:

```json
{"permissions": {"allow": ["Bash(pnpm tsc --noEmit)"], "ask": ["Bash(git push *)"], "deny": ["Read(./.env)", "Read(./.env.local)", "Read(./secrets/**)"]}}
```

Ask Claude to open `.env` with the `Read` tool to test it, and Claude Code blocks the call. A script that opens the file itself is outside the rule's reach.